**What is the `review-issue.md` file under `.claude/commands` in the Claude Cookbooks repo for?**

In the anthropics/claude-cookbooks GitHub repository, `.claude/commands/review-issue.md` defines a command whose description reads "Review and respond to a GitHub issue". The command takes one argument, `$ARGUMENTS`, which is the number of the issue to review. Its task statement has Claude review that GitHub issue and help draft an appropriate response based on the repository's community guidelines. The Claude Cookbooks repository itself holds code and guides designed to help developers build with Claude, and this command deals with the issues that people file against it.